Global is the endpoint type in Claude in Amazon Bedrock (`bedrock-mantle`) that is designed for maximum availability. It routes requests dynamically across all available regions and adds no pricing premium. These models can use it: Claude Fable 5.1, Claude Fable 5, Claude Opus 5.5, Claude Opus 5, Claude Opus 4.8, Claude Opus 4.7, Claude Sonnet 5.5, Claude Sonnet 5, Claude Haiku 5.5, and Claude Haiku 4.5.